A reliability engineer has to decide what her pipeline does when a helper agent answers in the wrong format. Should a malformed reply stop everything, or be kept? And is a blank reply the same case?

The support-desk example in anthropics/single-agent-loop-kit treats the two differently. Its function `run_subagent_as_tool`, in `app/subagents.py`, checks each subagent result against `app/subagent_response.schema.json`. A result that fails to fit the schema is still passed on, but it is marked low confidence and carries a caveat, so whatever receives it knows to be wary. An empty result is not passed on that way; it counts as an error. This behavior came in with the v1 change, which called the `diagnostics` subagent as the `diagnose_device` tool.